A help desk technician, Omar, gets a ticket saying Claude refuses to open a supplier's portal in the browser, yet the portal is not on the blocked list he exported. The Claude Compliance API explains it. `GET /v1/compliance/organizations/{organization_id}/settings` returns three related settings:

- `claude_in_chrome_default_site_policy` ("Default for all sites"), a string that is `allow` or `block`
- `claude_in_chrome_blocked_sites` ("Blocked sites"), a string list
- `claude_in_chrome_allowed_sites` ("Allowed sites"), a string list

Under `allow`, Claude can use every site except those on the blocked list. Under `block`, Claude is limited to the sites on the allowed list. Omar should check the default policy first, because it can block sites that never appear in `claude_in_chrome_blocked_sites`. If the value is `block`, the portal is unavailable unless it is on the allowed list.